Reviewing a colleague's configuration for a bike-sharing operator, a developer spots a pasted credential in the file meant for the Helm install. The goal is to let Claude search internal docs and records, and an older install is staying in service.

For a Claude Enterprise MCP tunnel, `values.yaml` never contains a token. It carries the tunnel ID, the domain, the routes to MCP servers, and the names of the Kubernetes Secrets:

```yaml
tunnel:
  id: tnl_01...
  domain: abc123.tunnel.anthropic.com
  connectTokenSecret: tunnel-connect
certificates:
  setupTokenSecret: tunnel-setup
gateway:
  config:
    routes:
      docs: http://docs-mcp.example.corp:8080
      search: http://10.0.12.7:9000
```

`tunnel-connect` and `tunnel-setup` are Secret names, and the connect token and setup token are stored in those Secrets separately. Because the older install is being kept, the developer creates this file in a new directory so that the older install's files stay intact.